**We're expanding abroad. Do I deploy one Claude support bot per language, or build a translation layer in front of a single one?**

Neither a bot per language nor a heavy translation process is needed. According to Anthropic's customer support guidance for Claude Platform, Claude can hold conversations in over 200 languages. That multilingual ability removes the need for a separate chatbot for each language you support, and for extensive translation work per language too. The guidance lists a need for scalable multilingual support as one of the considerations for choosing Claude over other large language models when building support chat.